**No todo `tool_use` blocks in the stream**

If an Agent SDK message stream shows no `tool_use` blocks for `TaskCreate`, `TaskUpdate` or the other task-tracking tools, check the model and the Claude Code binary. The SDK's bundled binary enforces the defaults, and from Claude Code v2.1.268 they cover only Claude Opus 4.7, Claude Sonnet 4.6, Claude Haiku 4.5 and earlier models. A session on another model must be opted in. A separate Claude Code install follows its own defaults and offers its own tool set; the options that select one are `cli_path` in Python and `pathToClaudeCodeExecutable` in TypeScript.